Claude Tag, the Claude app that works in Slack channels, does not by default feed an organization's Slack conversations with Claude into the training of Anthropic's models. Anthropic's model training policy describes when data is used. As for retention, Claude Tag data is kept until an admin action deletes it, although an organization may have had a retention period set for its sessions.